Case-insensitive header matching, introduced in `anthropic` Python SDK 1.x, leaves most 0.x code untouched. An upgrade has to fix just two patterns. The first is one header name written in two casings by code that counted on both lines going out; it should send a single comma-joined value. The second is a header value of type `bytes`, which now raises and must be converted with `.decode()`. Header code that matches neither pattern stays as it is.